When a job is too large to hand to Claude in one massive prompt, a developer can divide it into smaller pieces and work through them in order. The work is then spread over several narrow requests to Claude instead of a single request that carries the whole assignment. This way of splitting a large task into sequential subtasks is called a chaining workflow, or simply chaining.